Farmers using an irrigation dashboard complain to its developer, Obi, about floods of cryptic diagnostics. He owns both ends: the Model Context Protocol (MCP) server that sends the messages and the client that shows them. The same component appears as "db", "DB" and "database".

MCP Logging, the feature for sending structured log messages from server to client, sets expectations for each side. Servers SHOULD rate limit log messages, include relevant context in the `data` field, use consistent logger names, and remove sensitive information. Clients MAY present log messages in the UI, implement filtering or search, display severity visually, and persist the messages.

The server fixes come first for Obi: throttle the output, settle on one logger name, and add context. The client features are optional. Logging is deprecated as of protocol version `2026-07-28`, so he SHOULD also migrate to `stderr` (stdio transports) or OpenTelemetry.